**First time setting up a Claude agent on Amazon Bedrock. How does the agent actually get at what it has saved from earlier sessions?**

It goes through tools. What the agent saves lives in a memory store, the Claude Managed Agents beta feature that carries information such as project conventions and prior mistakes across sessions. On Amazon Bedrock, the service runs memory tools, and the agent uses those tools to reach the store. No directory for the store is mounted in the sandbox on this platform, so don't write prompts that send the agent to a file path for its memories. AWS's documentation has the setup steps. Your own memory store requests on Bedrock use the `managed-agents-2026-04-01` beta header, not `agent-memory-2026-07-22`.